Workers have now failed at the same lemma for two rounds, and a theoretical computer scientist suspects they are all being steered by one sketch. In escalated rounds, `/math-proof:siege` (a Claude Code skill in the math-proof plugin) has a provision for this. When the same missing statement, the one unproved step toward the goal, has already been attacked in two earlier rounds, one query is stripped down. It receives only the statement and the statements of the cited ledger entries, with no proofs and no sketch. That worker must first derive for itself that the statement would complete the [GOAL], then attack it by a first move none of the listed attempts used. If it finds that the derivation does not go through, or that the statement is implausible, it says so, and the judge acts on that result under the summary's progress rule.